**Q: Yesterday I improved my reviewer agent's system prompt, but my lead agent still calls the old one. I never set a version. What's going on in Claude Managed Agents?**

An unversioned reference is still pinned. When a `predefined_agents` entry such as `{"type": "agent", "id": agent.id}` has no `version`, it resolves to that agent's latest version at a particular moment: when the listing agent is created, or when an update sends the list. Later edits to the reviewer aren't picked up.

To move forward, update the lead agent and include the list in that update, since an update that omits it keeps the existing pins. The rule covers both `subagents` and `workflows` lists. Managed Agents is in beta, and the `multiagent_20261001` type that holds these lists isn't available on Amazon Bedrock.